**Archiving versus deleting a replaced vault credential**

Archiving a vault credential can leave its secret stored, so it isn't the cleanup to use after moving to workload authorization grants (beta) in self-hosted Claude Managed Agents. When a `wag` credential replaces another credential for an MCP server, wait until nothing uses the earlier secret. Then revoke that secret at the place where it was issued, and delete the credential that held it.